**Shell values that leak into the Compose stack**

Variables left in your shell can reach a self-hosted Claude Managed Agents deployment during a Docker Compose restore. Three of them pass straight through to the `cma-server` service, and a fourth overrides what you put in `.env` for workspace retention. Use a terminal free of the first three, `ANTHROPIC_API_KEY`, `ANTHROPIC_AUTH_TOKEN`, and `ANTHROPIC_BASE_URL`, and export `COMPOSE_FILE` there if the stack relies on it. For the fourth, record its exported value and then unset it: `CMA_SANDBOX_WORKSPACE_KEEP`.